Extra spend on Claude Enterprise is sometimes justified and sometimes only a symptom, and an admin needs to know which before allowing more of it. The moment to check is when someone asks for a higher spend cap. Questioning every such increase request ahead of approval is one of the review habits that keep spend managed instead of merely capped.